Nobody at a bike-sharing operator can say for certain which Claude workspaces and agents exist, or who changed them last month. The rest of their infrastructure lives in reviewed files in a repository, and the platform engineer wants the Claude setup to live there as well.

Anthropic publishes an official Terraform provider for this, named `anthropics/anthropic`. It manages Claude Platform resources, such as workspaces and agents, as code. The management is declarative: the engineer describes the resources that should exist instead of scripting each step to create them.

The provider fills a different role from Anthropic's client SDKs. The rider-support feature that sends messages to Claude uses a client SDK, which is a general-purpose Messages API client. The definitions of the workspaces and agents go in Terraform files that use `anthropics/anthropic`.